**Lock screen kicked in mid-run. Resend the last good image?**

My VM locks itself during long jobs and capture fails. I'm using Claude's computer use tool (`computer_toolset_20260801`) and thought of reusing the previous frame.

**Answer:** Report the failure instead. A screenshot that can't be taken is a failed action, so answer that `screenshot` call with an error result in a user message:

```json
{
  "role": "user",
  "content": [
    {
      "type": "tool_result",
      "tool_use_id": "toolu_01A09q90qw90lq917835lq9",
      "toolset_name": "computer",
      "content": "Error: Failed to capture screenshot. Display may be locked or unavailable.",
      "is_error": true
    }
  ]
}
```

Replace the ID with the one from Claude's call. If other computer actions came after it in the same turn, leave them unexecuted and answer each with "Not executed: an earlier computer action in this turn failed."